Claude can convert existing static forms into interactive PDFs, which are forms that people fill out directly in a PDF reader. The user uploads the prior forms and has Claude make batch edits that add interactive elements to them. Interactive elements in Claude's PDF forms include text fields for typing, dropdowns for selecting an option, and checkboxes, so older documents become fillable on screen.